**I want my Claude Managed Agent to have the built-in tools, but the job doesn't need the web. How do I configure that in TypeScript?**

Enable the built-in toolset, `agent_toolset_20260401`, by default and switch off the two web tools by name. Put this entry in the `tools` array of the beta call `client.beta.agents.create`:

```typescript
{
  type: "agent_toolset_20260401",
  default_config: { enabled: true, permission_policy: { type: "auto" } },
  configs: [
    { name: "web_fetch", enabled: false },
    { name: "web_search", enabled: false },
  ],
}
```

`default_config` turns tools on and sets the `auto` permission policy, under which a tool call can pause for your approval. The `configs` array holds per-tool settings, here disabling `web_fetch` and `web_search`. Set `enabled` to true on either one only when the job needs the web.